A QA engineer named Tomás watches Claude Code clean up test output with the PowerShell tool enabled. One delete is refused instantly, while another brings up an approval prompt, and he wants a way to predict which will happen.

For `Remove-Item`, Claude Code looks at the target and applies the first case that matches, in a fixed order:

1. System paths, such as a drive root or the home directory, are denied in every permission mode.
2. Wildcard targets, such as a bare `*`, are denied in every permission mode.
3. The working directory or one of its parents, with `-Recurse`, goes through the normal approval for the current mode, except that `bypassPermissions` skips this check.

Order settles overlaps. If Tomás starts a session in his home directory, a recursive removal of it matches the first case, so Claude Code denies it without prompting.